**Scalar, structured and repeatable flags in `ant`**

Flags in the `ant` CLI carry scalar fields and short structured values of a Claude API request. A scalar field maps straight to a flag, as `--title` and `--environment-id` do. A structured field accepts strict JSON or a relaxed YAML-like form in which keys are unquoted and string quotes are optional.

```bash
ant beta:sessions create \
  --agent '{type: agent, id: agent_011CYm1BLqPXpQRk5khsSXrs, version: 1}' \
  --environment-id env_01595EKxaaTTGwwY3kyXdtbs \
  --title "CLI docs test session"
```

Sessions are a beta resource. Repeatable flags, such as `--tool` and `--event`, build arrays by appending one element each time they appear.